The Files API plus code execution is the Claude API combination for reducing the cost of tables and PDFs in context, while images are best downscaled to what the task needs. The code execution sandbox only adds tokens when there is nothing to extract or compute, so leave it off in that case. Token counting covers a related problem: used as an ingestion gate, it controls user-supplied input that has no size bound.